# Troubleshooting `claude plugin test` for Claude Code mods

`claude plugin test` prints each test's name and whether it passed, and it exits with status 1 if any test fails, so CI can rely on the exit status. A *stub* in the entries below is a hook, registered with the test's `on` argument, that answers in Claude Code's place.

**`declares no test(): nothing ran`**
A test file contains no `test()`. Every test file needs at least one. Test files end in `.test.ts`, may be placed anywhere in the plugin directory, and import the kit from `claude-code/testing`.

**`claude plugin test: hooks modules are turned off`**
Your own mods can't load in the shell that ran the command. The reason is printed with this message, and the exit status is 1.

**`returned neither { value } nor { deny }`**
This appears under `the engine reported:` in a failed test's output. A stub for a mods API call handed back a bare value, and that fails the test. Wrap the answer:

```typescript
// Fails
on('store.get', () => 7)

// Works: the mod's $.store.get resolves to 7
on('store.get', () => ({ value: 7 }))
```

The wrapper isn't universal. Stubs for Claude Code events such as `tool.call` or `turn.step` return the event's own result, for example `{ result: 'ok' }`, and so do stubs for `$.session.send` and `$.prompt.fill`.

**`no implementation for` and a name**
Also listed under `the engine reported:`, this means that the mod made the named call and nothing answered it. Register a stub for that name.

**The test has no way to fire `ui.close`**
That is expected. A mods API call like `ui.close` can't be fired from the test itself. Drive the mod until it makes the call, for instance by pressing the button that closes the pane.